A content manager at a logistics software firm handles several kinds of writing in one week: a first message to a prospect, a second nudge, the opening of a large bid and a social announcement. She wants to know whether worked samples exist for each format.

The Brand Voice plugin, built by Tribe AI for Claude Cowork, keeps such samples in before-after-examples.md, a reference file of its brand-voice-enforcement skill. The content types it illustrates include a cold outreach email, a follow-up email, an enterprise proposal executive summary and a LinkedIn post, which match her four tasks. Each appears first as a generic draft and then as a rewrite with the brand voice enforced, using a fictional B2B SaaS company. The file advises matching the content type at hand to the closest example and noting which voice attributes are most active for it.